**Do I need to build something before Claude can make Word or PowerPoint files?**

*I assumed I'd have to install or write an add-on to get real .docx and .pptx files out of Claude.*

No building is needed. Anthropic Skills, which are Skills (folders of instructions, scripts, and resources) that Anthropic creates, tests, and maintains, already cover enhanced document creation for Excel, Word, PowerPoint, and PDF files. They are what runs behind the scenes when Claude creates those files. You don't have to name or call them, since Claude invokes them automatically when your request makes them relevant. One condition applies to all Skills: Code execution and file creation must be enabled.